**Q: We enabled file uploads to connectors on our Claude Enterprise plan, but one connector still won't receive files. How do I fix it, and will anything break?**

Remove the connector and add it again from the connectors directory. That's the fix on Team and Enterprise plans when a connector can't receive files through file transfers, the beta feature that lets Claude send files to connected apps.

One thing can change: removing a connector can reset who has access to it, so check its access after you add it back. The app's developer also needs to have added file support, and custom connectors or MCP servers you add yourself don't work with file transfers.